**Briefing: What the Bluefish Plugin Adds to Claude**

*What it is.* The Claude marketplace carries a plugin named Bluefish, presented under the line "Agentic Marketing for the Fortune 500." The page is claude.com/marketplace/plugins/bluefish. The plugin makes Bluefish data available directly in Claude as a basis for AI marketing decisions.

*What it contains.* Ten tools come with the plugin. Sorted by the wording of their names, they are:

| Name pattern | Tools |
|---|---|
| Begins with `ai_` | `ai_citations`, `ai_sources` |
| Ends in `_scores` | `brand_positioning_scores`, `brand_safety_scores` |
| Begins with `list_` | `list_accounts`, `list_job_dates` |
| Begins with `search_` | `search_concepts`, `search_responses` |
| Other | `explain_concepts`, `get_brand_account_config` |

This grouping follows the names only and falls into five pairs.

*What the listing says it answers.* Bluefish's marketplace listing names three questions that a user can examine in Claude:

1. Why did the brand's visibility, favorability and accuracy move?
2. Which sources drove that change?
3. Where are competitors gaining?

*How to read these claims.* The description of what users can see comes from the marketplace listing itself, which opens with the sentence "Ground every AI marketing decision with Bluefish data, directly in Claude." The first question concerns the brand's own three measures, the second concerns the origin of a change, and the third concerns rival brands.